# Worked Example: Lockout Wording in a Downtime Request

Suppose a supervisor types "downtime report" to Claude with the Claude for Manufacturing plugin installed. That phrase is among the requests that the `daily-production-report` skill is meant for, alongside "morning report," "production report," "how did we do yesterday," "what's our OEE," "what's late" and "what do I take into the production meeting."

**What goes on top.** Even if the supervisor wants only the downtime part, the skill has the lockout lines lead the reply and the page. Its lockout script, `pulse_compute.py`, prints lines prefixed `safety:`, and these are reproduced word for word with the prefix removed.

**A machine the script cannot see.** Imagine that a diagnosis earlier in the conversation puts another machine on the *Down or under repair* list. The script reads files only, so the skill tells Claude to add a line for that machine above the script's lines. The same applies to *The lockout list*, and to machines flagged through a CMMS (maintenance system) connector. The template is:

*Lock out <machine> before anyone works on it. Precaution, not a finding: <record> on <date> records "<its words>".*

**The summary wording.** A lockout line is an instruction, not a status. The summary says "lock it out". It does not say "it is locked out" or "keep it locked out" unless a person or a record says that it is, and the lockout lines remain on the page even then.

**If the script had failed or could not run.** Claude is told to build both lists from all the records and write: "Follow your plant's lockout procedure before anyone works on a machine. This is not a safety assessment, and a machine this report does not name is not cleared."